**Q: I know prices are taboo in MCP calls. But development cost and market share aren't prices, so those are fine, aren't they?**

Both are prohibited in their own right. Under the Model Context Protocol (MCP) Antitrust Policy, participants in Project Meetings (project-related or sponsored meetings, conference calls and other forums) must not, in fact or appearance, discuss or exchange information about an individual company's current or projected cost of procurement, development or manufacture of any product. What your firm spent building a product, or expects to spend, is therefore out of bounds. An individual company's market share is equally off limits, whether the figure is for one product or for all of its products. Questions about borderline cases should go to your own counsel.